`managedMcpServers` changed in Claude Desktop v18.35363.2 (2026-12-04) for third-party deployments. An entry's `headers` and the output of its `headersHelper` went only to the scheme, host and port of that entry's `url`. If a sign-in address elsewhere needed those headers, administrators had two options before computers updated: serve that address at the same scheme, host and port, or exempt it at their gateway.